**What actually gets modified when you hill-climb?**

*A teammate said she "hill-climbed" our Claude support bot. Did she change the model, the tests, or something else?*

She most likely changed your app's code. Hill-climbing is a workflow for iteratively improving a Claude-powered app against a fixed eval, and you reach it with this command:

```
/claude-api hillclimb
```

An eval is a set of cases that scores the app's behavior. In hill-climbing the edits go into the app's codebase, while the eval stays the same and acts as the yardstick for each version. The workflow runs the eval, reads the failures, changes something in the codebase and runs the eval again.